List Project Tag Values, a Claude Admin API endpoint in beta for eligible Claude Enterprise organizations, can be called with curl:

```bash
curl https://api.anthropic.com/v1/organizations/apps/project_tag_keys/$PROJECT_TAG_KEY_ID/values \
    -H 'anthropic-version: 2026-10-21' \
    -H 'anthropic-beta: ce-project-tags-2026-10-09' \
    -H "Authorization: Bearer $ANTHROPIC_API_KEY"
```

`$PROJECT_TAG_KEY_ID` holds the tag key's ID, prefixed `tkey_`. `$ANTHROPIC_API_KEY` holds an organization-level Admin API key with the `read:project_tags` scope, sent as a bearer token. The `anthropic-beta` header is required, and leaving it out returns `404`.